More thinking budget per worker and a wave of up to `{CAP}` queries are meant to be concentrated on one target: the single unproved step that would complete the chain to the goal, written out in full. The judge is told to use most of the cap there, "not on surveys, and not on breadth for its own sake." These instructions open the Escalation rule, which the math-proof plugin's `/math-proof:siege` skill applies from round ESC_ROUND while no complete written proof or refutation is in hand.